**`@mcp.resource()` in the MCP Python SDK**

`@mcp.resource()` is the decorator that defines a resource, meaning data that a Model Context Protocol (MCP) server exposes to clients. In the MCP Python SDK it takes the resource's URI and a `mime_type` parameter, which hints to clients what kind of data is returned. The same decorator defines direct resources (static URIs) and templated resources (URIs with parameters). Here `mcp` is the server object and `docs` holds documents by ID:

```python
@mcp.resource(
    "docs://documents",
    mime_type="application/json"
)
def list_docs() -> list[str]:
    return list(docs.keys())
```